**Comparing the four connectors of Claude for Manufacturing**

Anthropic's Claude for Manufacturing plugin works with four connectors once they are connected. They differ in what they supply and in where they are set up.

| Connector | Used for | Declared by the plugin? |
|---|---|---|
| Microsoft 365 | Documents, mail, the export landing folder | No, enabled in Claude |
| Oracle NetSuite | ERP records | No, enabled in Claude |
| Infor M3 | ERP records | No, enabled in Claude |
| Autodesk Fusion | CAD and CAM | Yes, in `.mcp.json` |

**Why Fusion stands apart.** Fusion's MCP server runs inside the desktop app on the user's machine rather than in the cloud, so the plugin's `.mcp.json` file declares it at a local address. The addresses for NetSuite and M3, by contrast, are specific to each account.

**The two ERP options.** NetSuite and Infor M3 are alternatives, and a plant connects one of them. A plant on M3 should know that it provides the plugin with no standard cost, quote history or routings. The skills state this and turn to their fallbacks, with `shared/erp-connectors.md` covering the details.

**What the Fusion link enables.** The skill `design-space-explore` needs a live CAD connection. It changes parameters on the model the user already has open and generates a batch of variants directly in Fusion. The plugin's README says the base model is never touched and nothing is designed from scratch. If the thing the user wants to vary turns out not to drive the geometry, the skill finds that out in its first check and stops without generating anything.